"Current" and "Aging" are the two youngest statuses in the aging analysis of the reconciliation skill in Anthropic's finance plugin. The analysis grades reconciling items, the differences left open when ledger balances are compared with other records, by how many days they have been outstanding. A Current item, 0-30 days old, is only monitored, since it is still within the normal processing cycle. An Aging item, 31-60 days old, is investigated: someone follows up on why it has not cleared.